**A colleague says the `prefix_diff.py` repo scan only cares about the `messages` array and ignores prompts and tools. True?**

No, `prefix_diff.py --scan` has patterns for the prompt and tool side as well. It flags three things there:

- timestamps and environment reads inside prompt builders
- the opening message rebuilt from state
- tool lists mutated after the session has started

These matter on Claude API models with preserved thinking, such as Claude Fable 5.2, because a `thinking` block's `signature` records the `system` prompt, the set of `tools` and every earlier message, and the API requires a match on replay. A hit is still just a regex match. Read the flagged code, then confirm it against a diff of consecutive requests or the API's response before calling it a real edit.